The payroll-prep skill in Anthropic's small-business plugin notes that payloads from Gusto and QuickBooks Payroll carry employees' SSNs, dates of birth, home addresses, and bank or card numbers. Claude is told to read past these fields. None of them may be reproduced in the run sheet that the owner approves, in the chat, or on any rendered page. The skill points to the plugin's shared file `../../shared/personal-data.md` for this rule.